`client.Beta.Messages.NewToolRunner` creates a tool runner in the Anthropic Go SDK, the object that loops between Claude and your tools. It takes a `[]anthropic.BetaTool` and an `anthropic.BetaToolRunnerParams` value, which carries the model, token limit and messages in `BetaMessageNewParams`. `RunToCompletion` then runs the entire conversation. Here `client` is the SDK client and `weatherTool` is a tool built with the `toolrunner` package.

```go
tools := []anthropic.BetaTool{weatherTool}

runner := client.Beta.Messages.NewToolRunner(tools, anthropic.BetaToolRunnerParams{
	BetaMessageNewParams: anthropic.BetaMessageNewParams{
		Model:     anthropic.ModelClaudeSonnet5_6,
		MaxTokens: 1024,
		Messages: []anthropic.BetaMessageParam{
			anthropic.NewBetaUserMessage(anthropic.NewBetaTextBlock("What's the weather in Tokyo?")),
		},
	},
})

message, err := runner.RunToCompletion(context.Background())
```